Every custom tool declared on a Claude Managed Agents (beta) agent needs some text saying what it does, and an empty string does not satisfy the API. Wrapping an MCP server for a self-hosted sandbox worker gives no exemption: the server's own text is carried over, so a tool that the server left undescribed has to be given text before it is declared. The required, non-empty field that holds this text is `description`.